A tool from an MCP connector does not show its own name on the spans that Claude for Excel, PowerPoint, Word or Outlook sends to a custom OpenTelemetry collector. The `agent.tool_execution` span records it as `mcp_tool` in `tool_name` and as `third_party` in `tool.owner`. Built-in tools such as `execute_office_js` or `get_cell_ranges` keep their names and are `first_party`, while remaining names become `unknown_tool`. Who ran the tool is a separate question: the add-in (`direct`) or the model provider (`server_tool`), as given by `tool.caller`. Individual invocations are told apart by `tool.id`. Custom collectors are for Claude Enterprise and direct-provider deployments.